**Wildcard entries in `frameDomains`: ports and the bare host**

A wildcard entry in `frameDomains`, the list of origins that an MCP App view in Claude embeds in an `<iframe>`, matches hosts below a domain. It can include a port, as in `https://*.example.com:8443`. It doesn't match the domain itself, so `example.com` needs its own `https://example.com` entry. For a custom connector, meaning one that a user adds to Claude by URL, declare each site with no wildcard.

This declaration covers the bare host and its subdomains:

```json
{
  "_meta": {
    "ui": {
      "csp": {
        "frameDomains": ["https://example.com", "https://*.example.com"]
      }
    }
  }
}
```